A support team lead has hundreds of product manuals. Her developer's current approach is to guess which pages matter and copy them into each request to Claude on Amazon Bedrock. They want the relevant passages to be found automatically.

The "Retrieval Augmented Generation" (RAG) module of Claude Academy's "Claude with Amazon Bedrock" course is the one to study. It introduces RAG, then covers text chunking strategies and text embeddings. Two lessons, "The full RAG flow" and "Implementing the RAG flow", cover the overall process and how to build it. From there the module turns to search techniques: BM25 lexical search, a multi-search RAG pipeline, reranking results and contextual retrieval. A quiz on Retrieval Augmented Generation ends the module, which sits between "Tool use" and "Features of Claude".